The `generate-account-plan` template in the partner-built Common Room plugin defines what each entry in its last three sections must contain. An opportunity is backed by a signal and carries a specific next step. A risk is backed by a signal and carries a mitigation. An action item names a specific action, an owner suggestion and a timeline.

```
### Opportunities
1. [Signal-backed opportunity with specific next step]
2. ...

### Risks
1. [Signal-backed risk with mitigation]
2. ...

### Prioritized Action Items
1. [Specific action] — [Owner suggestion] — [Timeline]
2. ...
3. ...
```